**Following an agent step by step**

A developer who wants to see what an agent did, one step after another, can route a record of that activity to whichever OpenTelemetry tool the team already prefers. On the Claude Platform, that record takes the form of OpenTelemetry (OTel) traces, which Claude Managed Agents, the Messages API, and Anthropic SDKs are all able to send to any OTel tool. Anthropic announced the feature, in public beta, on October 14, 2026.